**Q: Is a `user` message in a remote session transcript exactly what Claude received?**

**A:** Not always. In any remote session returned by the Compliance API, such as a Cowork session in the cloud, Anthropic's servers can add text for Claude to a `user` message. That affects the transcript in two ways. Some of the added text is left out, so the message you retrieve can be shorter than what Claude received. The added text that remains isn't always marked, so a `user` message can contain words that the person didn't write, with nothing to flag them.

Treat the message neither as a complete copy of Claude's input nor as purely the person's typing. These transcripts come from the remote session endpoints, which only Claude Enterprise organizations can use.